**Code review: moving a thinking request to Claude Opus 5.6**

A pull request in a TypeScript project swaps the model ID in a Claude API call and leaves the rest alone:

```typescript
const response = await client.messages.create({
  model: "claude-opus-5-6",
  max_tokens: 16000,
  thinking: { type: "enabled", budget_tokens: 2048 },
  messages: [{ role: "user", content: "What is 27 * 453?" }],
});
```

**Comment 1, blocking.** This call returns a 400. The `{ type: "enabled", budget_tokens: N }` form is how older Claude models turn on extended thinking, with N at least 1024 and below `max_tokens`. The value 2048 is valid under that rule, but the parameter itself is gone on Opus 4.7+, Sonnet 5+, and Fable / Mythos 5/5.1/5.2. On Opus 4.6 and Sonnet 4.6 it is only deprecated.

**Comment 2.** Please don't replace it with `{ type: "disabled" }`. Claude Opus 5.6 always thinks, as do Claude Sonnet 5.6 and Claude Opus 5.5, and all three reject `disabled` with a 400 whatever the effort level. Either drop the `thinking` field or send `{ type: "adaptive" }`; the two are equivalent on these models.

**Comment 3.** The budget was there to control how deeply the model reasons. On these three models that job belongs to `output_config.effort`, which is `medium` when unset. Claude Opus 5 has a different default, `high`, so state the level you want.

**Suggested version:**

```typescript
const response = await client.messages.create({
  model: "claude-opus-5-6",
  max_tokens: 16000,
  thinking: { type: "adaptive" },
  output_config: { effort: "high" },
  messages: [{ role: "user", content: "What is 27 * 453?" }],
});
```